The **Steward** menu sets when PR Steward, the Claude feature that pushes fixes to GitHub pull requests, starts in a given repository. To reach it, open the **Claude Ship** page in your Claude organization settings, click **Edit** beside the repository, and open **Steward**. Four options appear: **Off**, **On**, **On (including drafts)**, and **Manual (@claude steward)**. With **Off** selected, PR Steward doesn't start in that repository. Setting up PR Steward takes an Owner role or the Claude Ship Admin permission.